Ravi, a solo developer, has an AI model score the outputs of his Claude prompt on Amazon Bedrock. Two answers that look equally good to him received a 7 and an 8, and he wonders whether to scrap automated scoring and return to skimming responses.

The variation is a known limit. Model graders, which make an additional API request so that another AI model can evaluate the original output, can be somewhat inconsistent. Claude Academy's Claude with Amazon Bedrock course says so directly, and it still presents them as a starting point for measuring and improving prompts systematically.

Ravi therefore has reason to keep the grader. Following the course, he scores every test case in his dataset, calculates the average score across them and tracks that number over time as he edits the prompt, while remembering that the underlying scores may not be perfectly consistent.